When Google Ads performance falls across an entire account, the work is to triage the drop and decide which fixes come first across campaigns. Prioritizing fixes is also part of running a Google Ads audit. In the Google Ads Optimizer plugin by Automations.app, available in the Claude marketplace, the skill for both cases is `google-ads-audit`.